**Q: I'm new to Claude for Manufacturing and trying to follow how `design-space-explore` gets from "here's what I want to vary" to a finished batch. Which supporting file covers that stretch?**

That is `reference/variant-generation.md`, which the skill uses for Steps 3 to 7. It covers three things: confirming the variant plan, generating the variants, and producing the manifest. The variant plan is the set of parameters, their ranges and the resulting count, and nothing is generated in Autodesk Fusion until the engineer confirms it. Counts grow quickly, since five parameters at five values is 3,125 combinations. The manifest is the handoff record with one row per variant, giving its ID, parameter values, computed properties, status and document reference.